**Backup models and beta features in a Python agent**

If the primary Claude model fails, a Python Agent SDK application can have one or more backups ready. Several backups are written as one comma-separated string, which goes in `fallback_model` on `ClaudeAgentOptions`. The primary itself, given by alias or by full name, goes in `model`. Neither is set by default (`None`). Beta features are turned on through a different option, `betas`, which holds `SdkBeta` values and begins as an empty list.

```python
from claude_agent_sdk import ClaudeAgentOptions


def with_backups(primary: str, backups: list[str]) -> ClaudeAgentOptions:
    return ClaudeAgentOptions(model=primary, fallback_model=",".join(backups))
```